Source code alone doesn't reveal how a service is deployed or who can reach it, yet those details affect which issues matter and how severe they are. To give Claude Security, the beta scanning capability for Enterprise plans, that information, open the project's Resources tab, add documents such as architecture docs, and edit the threat model. Severity ratings on findings follow from that threat model, so correcting it is how a team influences what gets flagged and at which level.